A game studio's Java tool generates dialogue drafts with Claude. The studio has just handed the developer a service account key that covers the whole organization, and she needs to say which workspace her requests are for.

When the key is a personal or service account API key scoped to the organization, the workspace ID is set in the `anthropic-workspace-id` request header. This holds for Claude API calls made through the Anthropic Java SDK. The header has this form, with the studio's real ID in place of the placeholder:

```
anthropic-workspace-id: <workspace ID>
```

The key itself is still supplied as usual, either through `ANTHROPIC_API_KEY` with `AnthropicOkHttpClient.fromEnv()` or through `apiKey()` on the builder. The Java SDK also has a per-request option for selecting a workspace, described under "Select a workspace" on Anthropic's Developer API keys page.